A QA engineer opened a host for his agent, saw it read a page successfully, and then watched a form submission to the very same address come back with a 403. He assumed the rule had failed to load. It had loaded; the access level explained the refusal. In NVIDIA OpenShell, the runtime used by the claude-quickstarts self-hosted sandbox demo, the endpoint he added looked like this:

```sh
openshell policy update "$sandbox" \
  --rule-name example \
  --binary /usr/bin/curl \
  --add-endpoint example.com:443:read-only:rest:enforce
```

The `read-only` part of the `--add-endpoint` value permits three HTTP methods: `GET`, `HEAD` and `OPTIONS`. A `POST` is not among them, so OpenShell still answers it with a 403 even though the host is allowed. A plain `curl` to `https://example.com`, which is a `GET`, returns `200` under the same rule.